If a person has to look at an output before it goes anywhere, the agent stays draft-only, and the review happens in the interface the founder runs. If the wanted result is a draft inside an outside system, for example a CRM note, an email draft, a ticket or a PR, the first version (v0) either produces just the draft text or uses an MCP write tool behind the `always_ask` permission gate. Anthropic's launch-your-agent skill sets out both mappings in its founder interview guide for Claude Managed Agents.